An engineer at a logistics company runs a shipment-tracking assistant on Claude. The workspace writes encrypted objects into a bucket in the company's own cloud account, and nobody on the team can open them. She wonders whether they pile up forever.

They don't. Under Enterprise Frontier Safeguards (EFS), which is in beta, these objects are Sealed Safety Data: prompts, responses, and model reasoning, encrypted in Anthropic's format. They exist for automated safety monitoring, and her team can't read them even in storage it owns. EFS requires customer-owned storage for this category.

Sealed Safety Data stays in the bucket only for a limited number of days, counted from when the request is sent. That span is called the retention period, and it is up to 28 days. The engineer can treat the encrypted data as temporary content when she thinks about how the bucket grows.